The placement context is the dict passed to `evaluate` in the Claude Cookbook's Python content moderation pipeline ("Content policy enforcement with Claude"), and changing it doesn't re-invoke the model. Fields extracted once can be re-evaluated with zero model calls. In the guide's synthetic example, which isn't real compliance guidance, a gambling ad got BLOCK for New Jersey under rule `5.1_nj_gambling_helpline` because its disclaimer didn't match `1-800-GAMBLER`. The California context below returned APPROVE, since that rule is out of scope there.

```python
evaluate(
    active["rules"],
    fields,
    {"country": "US", "state": "CA", "channel": "display", "advertiser_tier": "managed"},
).explain()
```